# Troubleshooting: a plugin eval run scored low or zero

**Symptom:** a with-plugin run from `claude plugin eval` (Claude Code v2.1.269 or later) has a score of 0 or well under what you expected.

Find the run in the JSON result under `cases[].arms.with[]` and check the possible causes in this order.

**Did the run end abnormally?** The `error` field is `null` or states why a run ended abnormally, for instance `timed out after 300s`. An error doesn't always mean the output went unscored, because some such runs are still graded on whatever they produced. If the run ended on an API error, however, it gets 0 and no grading happens.

**Did a mock stop it?** Mocks answer MCP tool calls during an eval. One can halt a run through `expect:`, `abort_when` or the agent-mock call budget. The run then has an `aborted` entry containing `server`, `tool` and `reason`, and it scores 0. Its `error` remains `null`, so looking at `error` alone misses this cause.

**Did graders fail?** When neither field explains the score, open `report.html` and go to the case. The with-plugin runs appear ahead of the baseline runs, and each grader shows a pass or fail chip. Any failed grader is already open with its explanation, and `llm` graders add the judge's votes and the evidence the judge saw.

If you prefer to investigate from a script, the JSON has that level of detail as well: grader results for each run with explanations and evidence, every grader definition, and the suite configuration.